**Surely dynamic workflows are opt-in, so a fresh upgrade of self-hosted Claude Managed Agents can't affect my rollback path?**

They aren't opt-in. Dynamic workflows (beta), in which an agent writes a script that your server runs in the background to start many agents, are on by default. Any agent whose multiagent type is `multiagent_20261001` has workflows unless its definition turns them off, and it can start a run without being asked.

That touches rollbacks directly. Once the first workflow run has happened, even one that failed, releases that predate dynamic workflows can't start on your database. Going back to such a release then means restoring a backup from before that run and losing later changes. Turning dynamic workflows off prevents a first run.